The builder of a meal-kit ordering bot wants to A/B test two candidates as the model that offers mid-task guidance: Claude Sonnet 5 and Claude Haiku 5.5. For a fair test, both must work with whatever model runs the bot.

In the advisor tool (beta header `advisor-tool-2026-03-01`), the guiding model is the advisor and the model running the bot is the executor. These two candidates have identical reach. `claude-sonnet-5` and `claude-haiku-5-5` each advise five executors: Claude Haiku 5.5, Claude Sonnet 5, Claude Opus 4.6, Claude Sonnet 4.6 and Claude Haiku 4.5.

If the bot's top-level `model` is one of those five, the experiment only swaps the `model` value in the `advisor_20260301` tool definition. On another listed executor, such as Claude Sonnet 5.5 or Claude Opus 4.8, both candidates are invalid and the API answers with a `400 invalid_request_error`.